Geologists discuss core-sample photos and scanned drill logs with a Claude API assistant. When the company rotates its storage signing key, every link in every saved conversation gets a new query string. The developer considers stripping all past reasoning to be safe.

Preserved thinking makes that unnecessary. Its prefix check verifies that the conversation before each replayed `thinking` block is unchanged, and a rotated or re-signed URL for an image or document passes as long as it serves the same bytes as the old one.

The app can swap in fresh links and replay the thinking as usual. The condition is on the bytes, so the developer should confirm that the new links point to the original files. A link that now returns a resized photo or a regenerated PDF serves different bytes and falls outside this allowance.